**I tried to picture revoking a connection with my API key against api.anthropic.com. What does the `auth.claude.com` call look like in Python?**

That route uses your app's client authentication: a client ID plus a client assertion, a JWT for the app's **Expected audience**. This ends one Linked billing connection (Claude Platform OAuth, in beta):

```python
import os
from pathlib import Path

import httpx2  # comes with the Anthropic SDK

response = httpx2.post(
    "https://auth.claude.com/v1/oauth/revoke",
    json={
        "connection_id": "ocon_01HV9Z",
        "client_id": "clid_01ABcDeFgHiJkLmNoPqRsTuV",
        "client_assertion_type": "urn:ietf:params:oauth:client-assertion-type:jwt-bearer",
        "client_assertion": Path(os.environ["CLIENT_ASSERTION_FILE"]).read_text().strip(),
    },
    timeout=10,
)
if not response.is_success:
    raise RuntimeError(f"Revoke failed: {response.status_code} {response.text}")
```

`CLIENT_ASSERTION_FILE` names the file holding the assertion. The `httpx2` package is installed along with the Anthropic SDK. Once the revocation takes effect, new requests that bill the customer stop until you exchange the code of a new approval.